Preservation of previous-turn thinking blocks is the default on these Claude models: Claude Fable 5, 5.1 and 5.2, Claude Mythos 5, 5.1 and 5.2, Mythos Preview, Opus 4.5 and later (Claude Opus 5.6 included), Sonnet 4.6 and later, and Claude Haiku 5.5. For Claude API prompt caching, this means that a regular user message, one that is not a tool result, can be sent with thinking enabled and the messages cache remains valid.